**Q: Desktop app or claude.ai for Cowork? My spreadsheets and PDFs are all on my laptop.**

Use the Claude desktop app. Claude Cowork, which takes on multi-step tasks across your files and connected tools, can be started from either the desktop app or claude.ai, but the desktop app is the one to choose when the work involves files on your computer. There you can select **Work in a folder** in the chat bar and pick the folder on your laptop that holds the spreadsheets and PDFs. Cowork reads what is in that folder and saves new files alongside the existing ones.